**Am I right that Anthropic made skills an open standard, so they aren't meant to be tied to Claude alone?**

That's right. On December 18, 2025, Anthropic published Agent Skills as an open standard. Skills are a way to teach Claude repeatable workflows, and Anthropic's stated belief is that they, like MCP, should be portable across tools and platforms. In its words, "the same skill should work whether you're using Claude or other AI platforms." Anthropic also said that it had been collaborating with members of the ecosystem and that it was excited to see early adoption of the standard.